Two parts of Daniel's sports-coaching app need the same video frame in different shapes. His motion analyser wants each colour plane separately, while his archiver wants one block of bytes to write to disk.

In the Zoom Video SDK for Linux, the `YUVRawDataI420` class serves both. It handles raw YUV video in I420 format, and the Linux API reference in the Zoom plugin (in Anthropic's `knowledge-work-plugins` repository) lists these accessors:

```cpp
virtual char* GetYBuffer() = 0;
virtual char* GetUBuffer() = 0;
virtual char* GetVBuffer() = 0;
virtual char* GetAlphaBuffer() = 0;      // Optional alpha channel
virtual char* GetBuffer() = 0;           // Full YUV buffer
virtual unsigned int GetBufferLen() = 0;
```

The analyser reads the Y, U and V planes one at a time through `GetYBuffer()`, `GetUBuffer()` and `GetVBuffer()`. The archiver takes the full YUV buffer from `GetBuffer()` and its length from `GetBufferLen()`. `GetAlphaBuffer()` returns an alpha channel, which the reference marks as optional.